The Zapier connector listing in the Claude marketplace adds a line of further supported apps after its job categories. That line names Tally, Squarespace Forms, Wix, Gravity Forms, Webflow, Calendly, Buffer, RingCentral, Google Calendar, and Google Docs. Calendly also appears among the connector's triggers, where Calendly bookings can start an automation.